**The idle timeout in Claude Code**

The idle timeout is Claude Code's built-in time limit for MCP tools. It works as a timer. Claude Code starts the timer at the moment Claude calls the tool. Each progress update, a short message from the tool saying how far along it is, sends the timer back to zero. If the timer climbs all the way to the idle timeout while the tool is still unfinished, Claude Code ends the tool call.